Sorted output from a Claude API list endpoint is requested with a query parameter, provided that the endpoint supports sorting. The direction must then stay fixed from one page to the next: a cursor obtained from an ascending listing is not valid in a descending request, and the reverse also holds. The parameter is `order`, set to `asc` or `desc`, and every `page` cursor is tied to the `order` value in effect when that cursor was created.